**`external_user_id` in vault metadata (Claude Managed Agents, Ruby example)**

`external_user_id` is the `metadata` key that this Ruby example uses to tie a Claude Managed Agents vault (beta) to one end user. A vault stores credentials for MCP servers. Here it is named after the user, Alice, and tagged with `"usr_abc123"`. The call returns a vault whose ID looks like `"vlt_01ABC..."`, and Alice's Slack OAuth credential is stored in it afterwards with `client.beta.vaults.credentials.create(vault.id, ...)`.

```ruby
vault = client.beta.vaults.create(
  display_name: "Alice",
  metadata: {external_user_id: "usr_abc123"}
)
puts vault.id # "vlt_01ABC..."
```